A developer may see an MCP App land in the panel beside the Claude chat after a user clicks the app's button to enlarge it. That's the expected result of a fullscreen request triggered by a click or key press: the side panel opens first wherever one exists, and full screen is reached from there. In organizations or conversations lacking the side panel, the same request takes the app directly to full screen if Claude offers that mode.